**Who supplies what when Claude uses a remote MCP server**

Three parties take part when an application on the Claude API uses a remote MCP server, which is a server that a company has deployed and that developers can connect to.

| Party | Contribution |
|---|---|
| Anthropic | The MCP connector API, used to connect Claude to third-party remote MCP servers |
| The company running the server | The deployed server and the connection instructions written for it |
| The developer | Reading the server's documentation, holding the necessary authentication credentials, following the instructions and deciding whether to trust the server |

**Anthropic's part** is the connector. It does not extend to the third-party servers, which Anthropic does not own, operate or endorse.

**The server company's part** is the service itself. Several companies have put such servers in place, and what they add is remote access, through the MCP protocol, to a variety of services and tools. That access enlarges the set of capabilities open to the developers who build with Claude and to the end users of their applications. Since connection instructions are server-specific, the company is also where a developer gets them.

**The developer's part** comes before the connection. It consists of consulting the chosen server's documentation, confirming that the required credentials are in hand, and reviewing the server's security practices and terms. Only trusted servers should be connected.

When a question arises during setup, this division indicates where to look. How to connect to one particular server is answered by that server's company, while using remote MCP servers with the Claude API in general is a matter of the MCP connector.